# Practice problems: MCP tunnels on Claude Platform

An MCP tunnel connects Claude Platform to MCP servers in a private network. Try each problem before reading its answer.

**1. A company has four workspaces and 10 active tunnels spread across them. Can it add an active tunnel in a fifth, empty workspace?**
No. The ceiling of 10 active tunnels applies to the whole organization. Workspaces determine ownership only: a new tunnel joins the workspace selected in the Claude Console sidebar's picker.

**2. A team has written an MCP server but has nowhere to run it. Does a tunnel solve that?**
It does not. A tunnel routes to servers and never hosts them, so the server must be running in the private network. The team also has to request access at claude.com/form/mcp-tunnels, because the feature is in research preview.

**3. Someone configuring an agent cannot tell two tunnels apart in the MCP server picker. Which value should have been chosen with more care?**
The tunnel name, which labels the tunnel in that picker, the tunnel list, and the detail page. The domain, such as `abcd1234.tunnel.anthropic.com`, is assigned automatically.

**4. An admin sees a notice where the Set up programmatic access toggle should be. Must creation stop?**
No. The notice means the role cannot manage federation rules, so the tunnel stack will use manual credentials, and the remaining steps are unchanged. Roles with that permission see the toggle, off by default.

**5. A deployment with programmatic access has the tunnel ID and domain. What else is required?**
It needs the federation rule ID (`fdrl_...`) and the organization ID, a UUID on the Console's Organization page (`platform.claude.com/settings/organization`).